**Q: I've put together plenty of offers by hand. Which pay components does the `/draft-offer` template in Anthropic's HR plugin break out?**

The Compensation Package table in the skill's output template has five rows:

```markdown
| Component | Details |
|---|---|
| **Base Salary** | $[X]/year |
| **Equity** | [X shares/units], [vesting schedule] |
| **Signing Bonus** | $[X] (if applicable) |
| **Target Bonus** | [X]% of base (if applicable) |
| **Total First-Year Comp** | $[X] |
```

Base salary is a yearly amount. Equity pairs a number of shares or units with the vesting schedule. The signing bonus is a dollar figure, while the target bonus is expressed as a percentage of base, and both are marked "if applicable". The last row gives total first-year compensation. The skill belongs to the `human-resources` plugin in Anthropic's `anthropics/knowledge-work-plugins` repository.